# Worked example: a first Binder Gauntlet run, in order

A protein engineer has Claude Code, the `binder-gauntlet` skill from Anthropic's `anthropics/life-sciences` marketplace and the open-source design tools on a GPU workstation. She wants a first panel of de novo miniprotein binders against the public sample target.

**Preparation.** She clones the repository to `~/life-sciences`, creates `~/binder-run`, pulls down the sample target with the fetch script and copies the tools template:

```bash
git clone https://github.com/anthropics/life-sciences ~/life-sciences
mkdir ~/binder-run && cd ~/binder-run
sh ~/life-sciences/binder-gauntlet/sample/fetch-sample.sh
cp ~/life-sciences/binder-gauntlet/TOOLS.md.example TOOLS.md
```

She then edits `TOOLS.md` so that it describes how each tool is called on her workstation.

**Setup check.** She starts Claude Code in `~/binder-run` and pastes in the setup check from the skill's guide. Anything it reports gets fixed before she continues.

**The run.** Next she pastes the guide's design brief. Claude Code manages the loop from here: it picks the site, runs the tools, reads their results, applies the checks and writes the report. Because the design and prediction tools sit on the same machine as the session, there is nothing to set up between the session and the GPU. The guide says that on this single-machine route, called Route A, compute, files and designs stay within her own infrastructure. A first run lasts about an hour on one GPU.

**Review.** She opens `report.md`, `designs.csv` and `dossier.md`. The panel she expects has about 30 designs of 50 to 120 residues. Each should carry a sequence, a modelled complex, the targeted site with its rationale, interface-confidence scores from two or more structure-prediction programs, a check of whether those programs agree on the pose, and a structural-cluster label.